The Learning Objective in the science teacher plan of Anthropic's `k12-lesson-differentiation` skill is a single statement that covers the below, at and above grade-level tiers together. For lessons where use of the OpenSciEd curriculum is confirmed, the skill gives a fixed pattern: "Students will figure out [DCI element] by using [SEP] to make sense of [phenomenon]." The DCI is the Disciplinary Core Idea, and the SEP is the Science and Engineering Practice.